The standard application path, in which a Claude Platform vendor's customers (end customers) apply to Anthropic for zero data retention (ZDR), has exceptions. A vendor that checks and marks end customers itself follows "Check which end customers are eligible" instead. A vendor whose end users can't direct or prompt the model, or that uses a cloud platform, reads the guidance for that case first. An end customer that also wants Enterprise Frontier Safeguards uses the application path for ZDR and a separate onboarding for Enterprise Frontier Safeguards.